**Wiley Scholar Gateway for Claude: which tools, exact names?**

There are two. The Claude marketplace listing for the Wiley Scholar Gateway connector names these tools:

- `search_wiley_fulltext`
- `getUsageLimit`

The two identifiers follow different styles. The first, `search_wiley_fulltext`, is all lowercase with underscores between the words, while `getUsageLimit` has no underscores and capitalizes the U and the L. For context, Wiley Scholar Gateway is described in its listing as a connector that searches current literature from Wiley journals so that Claude can produce responses grounded in peer-reviewed sources, with verifiable citations and DOI (digital object identifier) links.